**Claude Opus 5.6 sometimes gets arithmetic wrong when I ask for just the number. Why?**

*I run at `medium` effort and tell it to reply with only the total. It's usually right, but now and then the figure is off.*

This is a known behavior of Claude Opus 5.6 with adaptive thinking, the mode where the model decides per request how much to reason. When a prompt asks for only a number and effort is `low` or `medium`, Claude Opus 5.6 occasionally skips steps and miscalculates. Your setup meets both conditions: a number-only request and one of those two effort levels. The prevention is to have the model work out its calculations, so revise the prompt to ask Claude Opus 5.6 to do the working.